A backend developer at a travel agency wants to log each incoming managed agent job in her own dashboard before it runs, yet leave the session setup and tool execution to a library.

With the Anthropic Python SDK she can claim work from the self-hosted environment herself with the poller and hand each item to the worker's `handle_item`. Both belong to the async-only `client.beta` interface. Two details matter. She iterates the poller with `auto_stop=False`, because `handle_item` stops the item itself. She also passes the values explicitly, since she holds the work object:

```python
async for work in client.beta.environments.work.poller(
    environment_id=..., environment_key=environment_key, auto_stop=False,
):
    if work.data.type != "session":
        continue
    await client.beta.environments.work.worker(workdir="/workspace", tools=tools).handle_item(
        work_id=work.id,
        environment_id=work.environment_id,
        session_id=work.data.id,
        environment_key=environment_key,
        work_secret=work.secret,
    )
```

The session ID comes from `work.data.id` and the secret from `work.secret`, while `tools` is her tool list.